Auto evaluation capabilities such as LLM as a judge had many times proven the superiority of Claude models for various use cases, particularly the most complex ones, according to Thomas Menard, L'Oréal's Head of Agentic Platform and LAB. Testing across its use cases was how L'Oréal came to select Claude. For conversational analytics, which answers employees' natural language questions about data, the company also ran extensive hands-on tests, as reported in the Claude case study on L'Oréal.